**Q: In this config for Claude's MCP connector I only wrote two values. Where do the others come from?**

```json
{
  "type": "mcp_toolset",
  "mcp_server_name": "google-calendar-mcp",
  "default_config": {"defer_loading": true},
  "configs": {"search_events": {"enabled": false}}
}
```

The gaps are filled by merging. In the MCP connector (beta, Messages API), each tool has two options: `enabled`, which turns it on, and `defer_loading`, which keeps its description from the model initially. Each is looked up in `configs`, then `default_config`, then the system defaults.

For `search_events`, `configs` supplies `enabled: false`. Its entry is silent on deferral, so `default_config` provides `defer_loading: true`. The remaining tools have no `configs` entry. They get `defer_loading: true` from `default_config`, and because neither layer sets `enabled` for them, the system default gives them `enabled: true`.